Clicking through tabs reveals a spreadsheet's errors one at a time. Seeing them gathered at the start, whether a duplicated entry, absent data or balances that fail to reconcile between sheets, lets a reviewer decide the order of work. Claude in Excel offers that overview on its own initiative after reading the workbook, and leaves the choice of what to tackle first with the user.